Vaadin Skills is a plugin listed in the Claude marketplace. It supplies skills and tools for building high-quality Vaadin 25 applications with Java/Flow. Its coverage spans five areas of work: theming, visual design, form layout, browserless UI testing, and code review that looks for workarounds in places where Vaadin already has an API.